**When Mantle lacks a model you use in Claude Code**

The models available on Mantle, the Amazon Bedrock endpoint that uses the native Anthropic API shape, may not include all the ones a Claude Code user works with today. Someone connecting without a gateway can run Mantle and the Invoke API side by side in a single session. Routing depends on the model ID: a Mantle-format ID such as `anthropic.claude-haiku-4-5` goes to Mantle, while any other goes to the Invoke API. Enable this with `CLAUDE_CODE_USE_BEDROCK=1` plus `CLAUDE_CODE_USE_MANTLE=1`. In PowerShell:

```powershell
$env:CLAUDE_CODE_USE_BEDROCK = "1"
$env:CLAUDE_CODE_USE_MANTLE = "1"
```